After the team's server passwords changed, an IT administrator decided that people should type the current one when connecting from Claude Desktop to a remote machine, instead of letting the app remember it. Asking everyone to decline the offer has had mixed results.

The managed setting `disableSshSavedPasswords` settles it:

```json
{
  "disableSshSavedPasswords": true
}
```

With the JSON boolean `true`, Desktop stops offering to remember SSH passwords and stops using saved ones when it connects. Turning the setting on does not delete passwords that were already saved.

The key is read from managed settings only and requires Claude Desktop v1.49585.0 or later. If the organization uses server-managed settings, the administrator must set it in both places: there and in the managed settings on the computer.